**What does `mcp.max_result_bytes` really control? A teammate doubled it to `16777216` on our self-hosted Claude Managed Agents server, expecting bigger MCP payloads to pass.**

The setting caps how many bytes of a single MCP tool result a session keeps. Whatever lies beyond the cap is dropped by the server. Its default is `8388608`, which is 8 MiB, and its environment variable is `CMA_MCP__MAX_RESULT_BYTES`.

Doubling it won't do what your teammate hoped. The server refuses any response over 8 MiB even when the setting is higher, so `16777216` lets nothing larger through. The useful direction is downward: you can shrink the value as far as the minimum of `1024`. At `1024`, a session keeps only that many bytes of one tool result, and the rest is discarded.